**Referring to a tool without naming the product**

One HR team may connect Workday while another connects BambooHR, and a plugin file has to be able to refer to either. Anthropic's knowledge-work-plugins repository on GitHub handles this in its `human-resources` plugin by writing a category name after two tildes. A reference to `~~HRIS` means whichever human resources information system the user has connected, whether that is one of those two products or another HRIS with an MCP server. The general form of this placeholder is `~~category`.